A new associate at a venture fund is asked why a drug that looked strong in phase 2 might still fail in phase 3, and she wants a framework. The forecast_scope.md prompt in Anthropic's Clinical Trial Forecast skill names the questions that a forecast model's parameters typically rest on, and Claude uses them as report sections:

1. The control-arm response under this design and population.
2. How much of the earlier-phase effect will carry into this trial, judged from precedent pairs in the class and indication.
3. The design, analysis and powering of this trial.
4. Safety, tolerability and operational risks that could end it.
5. The bar for success, both regulatory and clinical.

Her question falls mostly under the second item. The list is typical rather than fixed: the prompt tells Claude to adapt it to the trial at hand, within 4-7 sections.